Counsel looking for a command to triage a regulator inquiry in Anthropic's Litigation Counsel Plugin will not find one listed yet. Regulator inquiries are among the kinds of incoming correspondence that the plugin's `inbound/` folder is meant to hold, but where demand letters and subpoenas each have a command, this type has only the label "future skill". That entry appears in `litigation-legal/inbound/_README.md` in the GitHub repository anthropics/claude-for-legal.